Estimate data is supposed to appear once in the earnings preview, in one table on the second page, with no repetition in other parts of the report. That table sets consensus beside the report's own estimate and the year-over-year change (columns Metric | Consensus | Our Estimate | y/y Change). Four standard rows cover revenue, EPS, gross margin and operating income, and two or three more hold company-specific KPIs like membership revenue, comp sales or eCommerce growth. The S&P Global earnings-preview-single skill calls it the Consensus Estimates Table.